Non-technical staff needed tools that would let them take part in technical work. Anthropic's case study traces this need at Gumroad, the remote-first e-commerce platform for digital creators, to the company's flat organization, where even customer support staff help develop the product. The study presents that need as the background to Gumroad's adoption of Claude.